`audit.jsonl` is the session audit log that Claude Desktop on third-party (3P) writes as a session in the Claude tab runs on the device. It sits in the session's working directory, under `local-agent-mode-sessions/` in the application-data directory. The app appends the full text of the user's prompts, Claude's responses, and tool inputs and results, such as the text of a file that Claude reads or writes. The log also records any thinking text that Claude returns, permission decisions, and session details such as the model and token usage. Code sessions don't write this file.